An engineering firm's simulation software is installed on its own cluster, and the agent's shell commands have to run there. A developer has begun hand-writing a loop that executes each tool call and posts the output back.

Claude Managed Agents (beta) offers prebuilt workers that drive a `self_hosted` environment. They are configured through `ant beta:worker` CLI flags, environment variables, filesystem paths and SDK helper options.

The loop exists because of a rule specific to this environment type. For sessions with `self_hosted` environments only, the integration is responsible for providing `agent_toolset` results, using `user.tool_result` events. The SDK helpers and the CLI do this automatically. The developer can set up a prebuilt worker through `ant beta:worker` or the SDK helpers and skip writing that result-posting code by hand.